Six attempts scored 0 for reaching a 15-minute session cap, and two charts per run were answered by Claude Opus 5 following a safety refusal. Both details apply to Anthropic's August 24, 2026 solo runs of one model on Chartography, a chart-reading benchmark run on Claude Managed Agents. The same model was measured again on October 7, 2026, at its default `high` effort, under the implementation and platform settings used for Claude Opus 5.5. It then produced 82, 79 and 79, a mean of 80.0. That model is Claude Fable 5.1.